**Q: As an admin for Claude for Government, can I stop people from pointing Claude Desktop at arbitrary directories? And does the restriction only affect the folder picker, or does it go further?**

Use the Allowed workspace folders setting on the Config page to restrict which local folders users may attach. Enforcement goes beyond the picker. The Claude Desktop client refuses folders outside your list in three places: the workspace picker, requests Claude makes during a session, and Claude's file tools. Choose the list with care, because in Cowork, the mode for longer tasks with a local workspace folder, Claude's file tools may both read and write in the folders you list.